The finance lead at a catering marketplace asks its only backend developer to cut what the quote-drafting feature spends on the Claude API. He has already turned on prompt caching and moved the nightly jobs to batch processing, and now he wants to flip three more settings in a single deploy.

He has reached a different kind of lever. Caching and batching are free wins: they lower the bill without lowering output quality. Effort (the setting that scales how deeply the model thinks and calls tools) and budgets are the first tradeoffs, and they give up capability in exchange for cost. Each should be measured against an eval, meaning a fixed set of sample quotes with an outcome check. He changes one setting, runs the eval, reads cost per completed task beside quality, keeps or reverts, and only then tries the next.